**Wasn't there a Code with Claude talk from a hackathon winner about keeping a codebase sane when Claude Code is writing huge amounts of code? Who gave it?**

Yes. A Code with Claude session page on claude.com describes a talk by the founder behind Elisa, a project that won a Claude Code hackathon. The subject is architectural coherence at speed: how to keep Claude Code's work architecturally coherent at a pace of about 10,000 lines of code per day, which the listing writes as "~10k lines/day". The description identifies the speaker by that role, as the founder behind the hackathon-winning Elisa project.